**Q: Does skill-creator run test prompts one after another? I worry about earlier runs leaking into later ones.**

Skill-creator has multi-agent support, announced by Anthropic on March 3, 2026, that addresses that concern. Anthropic identified two problems with running evals (tests that check Claude does what you expect for a given prompt) sequentially: it can be slow, and accumulating context can bleed between test runs. With multi-agent support, skill-creator spins up independent agents that run the evals in parallel. Each agent works in a clean context and has its own token and timing metrics. Anthropic summarized the outcome for Agent Skill authors as "Faster results, no cross-contamination."